# Design note: a data analysis service on the beta Claude Messages API

**Scope.** The service sends requests to `POST /v1/messages`, lets Claude use tools to analyze data, and then asks for a written summary.

**Tool versions.** Besides custom tools (`BetaTool`), the `tools` array accepts tool types versioned by date, so our configuration records the version chosen for each. Code execution is offered as 20250522, 20250825, 20260120 and 20260521. Bash has 20241022 and 20250124, the text editor has 20241022, 20250124, 20250429 and 20250728, and memory has 20250818. Later features could draw on web search (20250305, 20260209, 20260318), web fetch (20250910, 20260209, 20260309, 20260318) or computer use (20241022, 20250124, 20251124).

**Tool control per step.** The loading step must call our custom loader tool. It uses the `BetaToolChoiceTool` variant of `tool_choice`, which makes the model use the tool named in `tool_choice.name`. The summary step sends `{"type": "none"}`, under which the model is not allowed to use tools.

**Container tracking.** Code execution is a container tool, so a response that used it has a non-null `container` field. We log the container's `id`, its `expires_at` date-time, and `skills`, which lists the Skills loaded in the container or is null.

**Response handling.** The response `content` is an array of blocks, not a single string, and the `type` of a block decides its shape. The simplest case is:

```json
[{"type": "text", "text": "Hi, I'm Claude."}]
```

Our handler branches per block, because the array can also hold thinking, redacted thinking, `tool_use`, `server_tool_use` and `web_search_tool_result` blocks.